**Our `.env` sets `SSL_CERT_FILE` already. To trust another internal CA on self-hosted Claude Managed Agents, should I repoint it at a fresh file?**

Leave the variable as it is and add the new certificate to the file it already names. That's the rule for Docker Compose whenever `SSL_CERT_FILE` is set in `.env`.

Kubernetes follows the same pattern. If `server.trustedCA.configMapName` has a value, add your certificate authority's certificate to `ca.pem` in that ConfigMap, because other connections can use it.

In both deployments the change ends with a server restart. On Docker Compose that is `docker compose up -d --force-recreate cma-server`. Any check running during the restart fails.